# Questions and answers: what users see and approve during MCP authorization

These answers apply to Model Context Protocol (MCP) authorization, specification version 2026-07-28.

**Does a Client ID Metadata Document stop `localhost` impersonation?**
Not on its own. A Client ID Metadata Document is a client metadata document fetched by the authorization server, and it cannot prevent `localhost` URL impersonation by itself. Further measures fall to the authorization server.

**What does the authorization server have to show the user?**
During authorization it MUST clearly display the hostname of the redirect URI. When the redirect URIs are `localhost`-only, it SHOULD also display additional warnings.

**Is attestation compulsory?**
No. An authorization server MAY require additional attestation mechanisms for enhanced security.

**What is the confused deputy problem in MCP?**
It concerns MCP servers that serve as intermediaries to third-party APIs. Attackers can exploit such a server, and with stolen authorization codes they can get access tokens that the user never consented to.

**Which servers must ask for consent client by client?**
MCP proxy servers that use static client IDs. For each dynamically registered client, such a proxy MUST get the user's consent, and it must do so before forwarding to a third-party authorization server.

**Why might a user be asked to consent a second time?**
The third-party authorization server may require additional consent of its own. That later prompt does not remove the proxy's obligation to obtain consent for the dynamically registered client beforehand.